Adding an OpenTelemetry destination has a data-handling consequence on Claude Platform. Anthropic then sends traces of Claude Platform activity in your organization to the third-party provider's OTLP/HTTP endpoint that you specified, in accordance with your provider terms and access controls. From the point of delivery, the data sits outside Anthropic. The service you selected holds it and applies its own retention and access controls.